Reports from a booking system's Claude-powered checker sometimes end mid-sentence, and nobody downstream can tell that they were cut off. The subagent loop in Anthropic's orchestration mode example (Python SDK, `claude-opus-5-6`) reads `stop_reason`, the response field saying why generation ended, and branches on it:

```python
messages.append({"role": "assistant", "content": response.content})
if response.stop_reason == "pause_turn":
    continue
if response.stop_reason != "tool_use":
    text = "".join(
        block.text for block in response.content if block.type == "text"
    )
    if response.stop_reason == "max_tokens":
        text += "\n\n(warning: subagent response was truncated at max_tokens)"
    return text
```

With `pause_turn`, the loop sends another request; the assistant content is already in `messages`. With `tool_use`, execution passes both checks and the requested tools run. Any other reason ends the loop and returns the joined text blocks. When that reason is `max_tokens`, the appended warning labels the booking report as truncated.